The procedure for retiring a Google Cloud customer-owned storage bucket in Enterprise Frontier Safeguards (EFS, in beta) has three ordered steps. First, take every workspace off the bucket. Second, send test requests and list the bucket until no new objects arrive. Third, stop any pipeline from applying the Terraform setup file, wait until the Anthropic account team confirms that Anthropic has stopped using the bucket, and remove only Anthropic's grants. Doing these steps in a different order can lose data. Customer-owned storage is the EFS option that keeps a workspace's Sealed Safety Data in a bucket in your own cloud account.